**A literature search that can't connect**

Kofi, a research librarian, asks Claude to pull records from a public website for a patron, and Claude reports that it can't reach it. Later, a search for papers on OpenAlex fails too.

With Claude Science (in beta, on paid Claude plans), some plugins look things up on public websites. If Claude can't reach a site that a plugin covers, the fix is to add the plugin that covers that site. On Team and Enterprise plans, an Owner may need to add the plugin first, so if Kofi's library is on one of those plans, he may have to ask.

The OpenAlex failure may have another cause: its site, `api.openalex.org`, may be waiting to be allowed.